**A pairing session: sending generated notes to Claude from PHP**

Two developers were connecting a script to the Claude Files API through the Anthropic PHP SDK. The script had already assembled meeting notes in a variable named `$content`.

The first developer suggested writing the notes to a temporary file and passing its path as `file:` to `$client->files->upload()`. Her colleague pointed out that the SDK treats a plain string there as the contents of the upload. The path would never be opened, and the uploaded file would contain only the path text. He added that the disk step was unnecessary, because `FileParam::fromString()` accepts in-memory content together with a file name and a content type.

She then asked which beta header to add. None, he said: the Files API is out of beta, and `$client->files` works without one on SDK 0.43.0 or later. The `files-api-2025-04-14` header belongs to older code, which can be migrated away from it.

They ended with this:

```php
use Anthropic\Core\FileParam;

$file = $client->files->upload(
    file: FileParam::fromString($content, 'name.txt', contentType: 'text/plain'),
);

$message = $client->messages->create(
    model: 'claude-opus-5-6',
    maxTokens: 1024,
    messages: [['role' => 'user', 'content' => [
        ['type' => 'document', 'source' => ['type' => 'file', 'fileID' => $file->id]],
        ['type' => 'text', 'text' => 'Summarize this document.'],
    ]]],
);
```

Reading it back, she checked the user turn. It holds two content blocks: a `document` block that refers to the upload by ID, and a `text` block with the request. The key inside `source` is `fileID`, with both letters of "ID" capitalized, while the property on the uploaded file object is `id`.